**`GET /v1/models` is erroring on our gateway and Claude for Outlook is broken too. Which first?**

Start with the endpoint. On an LLM gateway that uses `gateway_api_format: anthropic`, a failing `GET /v1/models` request stops sign-in to the Claude add-in with an error, so repair it before other Outlook troubleshooting. This differs from the case where the request succeeds but can't include any Claude models. In that situation a user can still sign in by typing a model ID on the "Enter model name" screen. Once the endpoint answers, go on to check that it lists a model Outlook supports (Claude Opus 4.7 or later, or Claude Sonnet 5 or later) under an ID that Outlook accepts.